**Can Claude pay a supplier or fix an invoice in Pennylane for me?**

It can do neither through the Pennylane connector. The connector, which links Claude to the Pennylane accounting platform, can't create, modify or delete data in Pennylane, and it can't move money. Correcting an invoice would mean modifying data, and paying a supplier would mean moving money, so both fall outside what it does. Its access is read-only: Claude can look up a supplier invoice or a supplier payment that you can already see in Pennylane and answer questions about it, while the record stays unchanged.